**Somebody told me you can prove a sensitivity table is hooked up properly by checking that the middle cell matches the model's own IRR. Is that what Anthropic's lbo-model skill relies on?**

That is the check it uses. In Anthropic's lbo-model skill, the row and column axes of a sensitivity table are built symmetrically around the leveraged buyout (LBO) model's actual assumptions. With a base entry multiple of 10.0x, for example, the axis is `[8.0x, 9.0x, 10.0x, 11.0x, 12.0x]`. The center cell therefore represents the base case, and its IRR (internal rate of return) or MOIC (total proceeds divided by total investment) must equal the model's actual IRR or MOIC output. The skill calls this match the proof that the table is wired correctly.